# Comparison: voiceflow-debug, voiceflow-evaluations and voiceflow-functions

The Voiceflow plugin for Claude includes three skills, or task-specific components, that all touch on whether an agent works properly. Their descriptions in the Claude plugin marketplace separate them by purpose, by subject matter and by conditions of use.

| Skill | Purpose | What it deals with | Condition or limit in the listing |
|---|---|---|---|
| voiceflow-debug | Diagnose broken Voiceflow behavior | Configuration, traces and transcripts | Use for wrong routing, failed tools, empty values or unexpected answers |
| voiceflow-evaluations | Create or run tests, define quality criteria, interpret results | Saved tests and evaluations | Interpret results without overstating coverage |
| voiceflow-functions | Create or debug function code | Sandbox behavior, fetch parsing, outputs and exit paths | Use when an existing integration or one API request cannot handle the logic |

Debugging appears in two of these descriptions, with different targets. The voiceflow-debug skill starts from a symptom, such as a tool that failed or a value that came back empty, and looks for the cause in the configuration, the traces and the transcripts. The voiceflow-functions skill debugs Voiceflow function code and how that code behaves in the sandbox, parses fetches, produces outputs and exits. It can also write such code in the first place.

The voiceflow-evaluations skill differs from both because its subject is measurement. It sets out what quality means through defined criteria, creates or runs the saved tests and evaluations, and reads the results without claiming more coverage than the tests provide.